**Q: I'm new to Claude for Manufacturing and found a few more plant documents after we finished setup. What happens if I hand them over now?**

You can supply them and say "here's more". The config profile contract in the Claude for Manufacturing plugin treats that as a reconfigure, meaning an update to the plant profile, the setup file that every skill reads at run time.

Two things follow under the contract. The new documents add rows to the profile's `### Documents read at setup` heading, and they touch only the values they were confirmed to change. A value in the profile is therefore not replaced just because a new document says something different. The current value and the proposed value are shown side by side, and only what you confirm is changed.